**A guest asks for order history**

When a shopper on an anonymous session asks for something that requires being signed in, such as past orders, the intended response is a request to sign in. Two pieces produce it. First, the backend method raises an exception that the project defines itself. Second, the executor's `domain_error` maps that exception and instructs the model to ask the customer to sign in. This is the pattern prescribed for generated code by the commerce-builder plugin's `/scaffold-commerce-agent` command, which builds agents on the anthropics/commerce-agents packages.